A game studio uploaded the script of an unannounced sequel to the Default Workspace so that a dialogue tool could use it. The lead developer added only the writers' service account to the project and assumed the studio's other tools could not reach the script.

That assumption fails for the Default Workspace. Every service account, and every user whose organization role allows API access, can use the Default Workspace in addition to any workspace they have been added to. Files uploaded with the Claude Files API are accessible across their workspace, so the script is within reach of all those accounts and users.

Files that must stay separate belong in their own workspace, accessed only with keys scoped to that workspace. The studio creates a workspace for the sequel, uploads the script there with a scoped key, and deletes the copy in the Default Workspace.